An application with a long list of tools spends part of its context window on describing those tools, because the Claude API counts definitions along with everything else in the request. That space is separate from what tool results or thinking blocks use. To shrink the portion taken by the definitions, the request can defer them, and the way to do that is the tool search tool.